**Glossary: positions in an Anthropic SDK request pipeline**

**Middleware.** A hook, also called an interceptor, through which the Anthropic SDK runs your code before the HTTP client sends a request and again after it receives the response.

**"Before" code and "after" code.** A middleware forwards the request by calling the next handler, which is `call_next(request)` in Python. Statements above that call are the "before" code and run on the way out. Statements below it are the "after" code and run on the way back.

**Client middleware.** The middleware passed in when the client is created, such as `middleware=[logging_middleware]` in Python.

**Per-request middleware.** Middleware attached to one call while the client stays unchanged. All SDKs apart from C# place it behind the client middleware, which makes it the inner layer. Take a client that logs every call and one request that adds a timer. The logger's "before" code starts the sequence, the timer's "before" and "after" code come next, and the logger's "after" code ends it.

**Handler list (C#).** The C# SDK calls its middleware list `Handlers`, as in `Handlers = [first, second]`. It is the exception to the previous entry, because nothing is appended for you. For a single request you supply an entirely new list of handlers, and they execute in the sequence that this list gives.

**HTTP client.** The component that sends the request once the last middleware forwards it. A request gets there only when all middleware has finished its "before" code. That order holds when you substitute a custom HTTP client for the default one, so the substitution is not a way around middleware.